During incident triage, a user may need to see which issues are open, which incidents exist and which alert policies are in place, and then locate the entities, dashboards and related services involved. Claude can review the first group and find the second when it is connected to New Relic. That access comes through the New Relic connector, available from the Claude marketplace.